**Timeline: How One Ticket's Priority Can Rise**

This invented sequence illustrates the priority rules of the ticket-triage skill in Anthropic's customer-support plugin, which ranks tickets from P4 (Low) to P1 (Critical) and attaches an SLA expectation, or target response time, to each level.

**Monday morning.** One user reports a partly broken export feature and has a workaround. The problem is inconvenient, blocks no critical work, and the customer is not escalating urgently. That profile matches P3 (Medium), which also covers small teams. A response is expected within 1 business day, and a resolution or update within 3 business days.

**Monday afternoon.** A second customer reports the same fault. For a duplicate, the skill says to link the new ticket to the existing one, notify the customer that this is a known issue being tracked, add the new details to the existing ticket, and bump priority if the report adds urgency. Multiple customers reporting one issue is also an automatic escalation trigger.

**Tuesday morning.** The workaround stops working, which is another trigger. The skill lists three more: a wait longer than the SLA allows, explicit escalation or a mention of executive involvement, and expansion in scope through more users, more data or new symptoms.

**Tuesday noon.** Customers find that their data is being corrupted. P1 covers data loss or corruption, a production system down, a security breach, or all or most users affected. Its signs include a product that cannot be used at all, exposed data, a security incident in progress, and a worsening issue. The expectation becomes a response within 1 hour, continuous work until the issue is resolved or mitigated, and updates every 1-2 hours.